A new design department is forming at Jamal's company, which uses Claude Enterprise. As the systems administrator, he wants his setup script to create a group for these people, and he wonders how the result will be labeled.

The Claude API's Create RBAC Group endpoint creates an RBAC Group, a role-based access control group, in the Claude Enterprise tenant.

```
POST /v1/organizations/rbac_groups
```

Groups created via the API have source type `"direct"`. The source type distinguishes them from groups provisioned by an identity provider, whose source type is `"scim"`. The difference affects later work: `"scim"` groups cannot be modified via the API, and neither can their membership. Jamal's design group will show `"direct"` because his script made it through the API. A separate endpoint, `POST /v1/organizations/rbac_groups/{rbac_group_id}/members`, adds a user to a group.